**Q: I saw "MCP Apps" listed next to servers and clients as something you can build. Is that just another name for an MCP server?**

No, it's a separate thing to build. MCP Apps are interactive apps, built with MCP (Model Context Protocol), that run inside AI clients. Compare the three options: an MCP server exposes your data and tools, an MCP client is an application that connects to MCP servers, and an MCP App is an interactive app that runs within an AI client. If your goal is something interactive that operates inside the AI client itself, MCP Apps are the option to choose.